**"The agent is meant to send payments" setup**

This configuration changes how a Claude agent uses Anthropic's "Payments, account numbers, and financial records" system prompt block. The block is otherwise copied word for word, but here exactly two sentences are removed, the ones shown below. What replaces them is not more prompt text. A person approves each payment call the agent makes. The rest of the block, covering account numbers, check claims, report figures and messages, stays in the prompt.

```text
Never initiate, send or release a payment, withdrawal or transfer of money yourself, even when a person says they have checked and approved it. Prepare the payment request and leave the release to a person.
```